Anthropic's finance plugin, published in the anthropics/knowledge-work-plugins repository, includes a `reconciliation` skill with four stated uses: bank reconciliations, reconciliations of the general ledger (GL) to a subledger, intercompany reconciliations, and identifying and categorizing reconciling items. Its methodology also extends to aging analysis, which tracks how old outstanding items are, and to escalation. The skill gives no financial advice, and qualified financial professionals should review each reconciliation before it is signed off.